A restaurant manager keeps sketching an app for scheduling kitchen staff. He has never programmed, and he assumes that he would need to hire engineers and a larger team before earning any money from it. He wants to know whether that assumption still holds.

Anthropic addressed this in its May 14, 2026 article introducing "The founder's playbook: Building an AI-native startup." The company said that AI is reshaping how startups are being built, and it described three things that founders who had never written a line of code were doing. They were shipping production applications. They were reaching revenue before scaling headcount. They were also building tools to automate their most tedious workflows. This is Anthropic's description of what founders were doing at the time, and it offered the playbook as a practical guide with exercises, frameworks, and prompts for using Claude.